# The active MCP working groups

The Model Context Protocol (MCP) has fifteen active working groups, each operating under its own charter and delivering outcomes such as SEPs, extensions, and code. In alphabetical order they are Apps, Core Primitives, File Uploads, Filesystems, Governance, Infrastructure, Inspector V2, Interceptors, Progressive Disclosure, Registry, SDK, Server Card, Skills Over MCP, Tasks and Events, and Transports.